**I subscribed to Claude Pro on my Android phone. If I move my account over to our Team plan, who cancels the subscription?**

For a Pro, Max, or Ultra subscription bought through the Google Play Store, Anthropic asks Google Play to cancel it as part of the move and to refund your unused time. This applies when you migrate a personal Claude account to a Team or Enterprise organization. Refunds usually take one to two weeks.

Because it's a request to Google Play, confirm the result yourself. Check Google Play after the migration, and if the plan still shows as active, cancel it there.